Claude Sonnet 5 (`claude-sonnet-5`) supports the same set of tools and Claude Platform features as Claude Sonnet 4.6, with a single exception. Priority Tier is not available on Claude Sonnet 5. An application moving from Claude Sonnet 4.6 therefore finds its tools and platform features supported on the newer model, unless it depends on Priority Tier.